Anthropic-held client credentials (`oauth_anthropic_creds`) need preparation in the developer's authorization server before anything is entered in the Claude developer portal. The developer creates a confidential client, meaning a client ID and secret for Claude, and registers this redirect URI for it:

```
https://claude.ai/api/mcp/auth_callback
```

The client ID and secret from that step are the values that then go into the portal for the connector.